**We're changing inference providers while moving Claude Desktop to the Enterprise Admin Console. I assume imported chats keep running on the provider they started with?**

They don't. Claude Desktop sends work that automatic import migrated to the inference provider that the console gives the user, even when the user did that work with a different provider. The timing depends on the item:

* A scheduled task that arrives turned on runs on the console's provider at its next scheduled time.
* Memory and instructions go to that provider in new conversations.
* Chats, tasks, and Code sessions go there when the user continues them.
* Chats and tasks also go there when Claude reads them from another conversation, so a user doesn't have to continue one for it to be sent.